**MCP Inspector for reviewing a server's tools**

The MCP Inspector lists every tool that a Model Context Protocol (MCP) server exposes, with no model in the loop. It is one of two ways to read a server's tool list before relying on that server; the other is your client, since most clients can show each tool's description. While reading, look for instructions that have nothing to do with the tool's job. If a description contains any, remove the server.